**Keeping peer machines isolated when managed settings say `false`**

Managed settings from an organization normally can't be overridden in Claude Code, but you can still turn on peer machine isolation when they leave it off. Put the value `true` in `.claude/settings.local.json` for one project, in `~/.claude/settings.json` for all your projects, or pass it with `--settings` for a single session. Those three sources win over a managed `false` for the `isolatePeerMachines` key.

```bash
claude --settings '{"isolatePeerMachines": true}'
```